Checking only the main model isn't enough before adding the wait tool, a running result, or a late result to a Claude Messages API request. Support for async tools is required of every fallback model and of the advisor model as well. An unsupported advisor `model` returns `cannot be used as an advisor in a request that uses async tools`. An unsupported entry in `fallbacks` returns `uses async tools, which that model does not support`. For the request's own model, the 400 error says `does not support async tools`.